**Q: Claude Code 2.1.281: any speedups for launch or resume?**

Both got faster. For interactive startup, Claude Code 2.1.281 stopped running three kinds of work before the first frame is drawn: git reads, startup telemetry, and the Bedrock/Vertex model-upgrade checks. The first frame no longer waits on those tasks.

For resuming, the release improved the time it takes to resume very long sessions that have been compacted. That gain is most noticeable when the session is resumed through the Agent SDK or through Claude Desktop.